"Why does asking for spend by `department` fail outright?" A developer at a veterinary clinic chain is building an internal cost page, and the request comes back as a `400` instead of rows.

She is using the Usage and Cost Analytics API's beta reports by project tag (beta header `analytics-usage-cost-2026-08-24`). A project tag is a key with a value set on a project, such as a cost code. Two causes are worth ruling out early.

One is access: the API returns `400` when the organization doesn't have access to project tags. The support article "Track spend by cost code with project tags" explains who has access.

The other is the key itself. Grouping by a tag key the organization never created also returns `400`. She should compare `department` with the tag's name on the claude.ai tags page, https://claude.ai/admin-settings/tags.